**Q: My prompt keeps changing. How can I tell later which version produced a given output?**

Anthropic field marketer Adam Ward handles this by having Claude do the bookkeeping. He recommends instructing Claude to save every update to the prompt document as a numbered version, together with a one-line note describing what changed. That leaves you a record of the prompts behind each past run. Ward gave this tip in an August 24, 2026 article about the weekly sales digest he runs with Claude Code, a prompt that picked up new rules as sellers and managers sent in feedback.